A craft brewery tracks its batches with a Java 8 program and would like Claude to write tasting notes. The brewer who maintains it assumes that a modern AI library would force a runtime upgrade first.

The Anthropic Java SDK needs no such upgrade, because it supports Java 8 and every later version. It gives Java applications access to the Claude API and offers both synchronous and asynchronous operations. Requests are put together with the builder pattern: you call `builder()`, chain one method per setting, and end with `build()`.

```java
MessageCreateParams params = MessageCreateParams.builder()
    .maxTokens(1024L)
    .addUserMessage("Write tasting notes for a smoked porter")
    .model(Model.CLAUDE_OPUS_5_6)
    .build();
```

The API calls read the same on every supported JDK, so this code survives a later upgrade unchanged. A runtime older than Java 8 is below the SDK's minimum.